**Briefing: Carta Healthcare's plans for its work with Claude**

*The company.* Carta Healthcare works on clinical data abstraction, the job of searching medical records for the answers that clinical registries ask for, such as whether a surgical patient developed an infection within 30 days. Its Lighthouse platform uses Claude as the AI engine for this work. Anthropic's customer case study on the company reports a reduction of up to 66% in abstraction time.

*The planned expansion.* In that case study, Carta Healthcare said it planned to extend its AI capabilities to more complex registry scenarios. The one example it named was cases with multiple procedures. This was a statement of intent, so multiple-procedure cases should be read as a goal and kept apart from the results that the company reported.

*Results already reported on complex cases.* For one large health system that abstracts over 22,000 surgical cases a year across 14 hospitals, complex cases that used to take an abstractor five or six hours dropped to 90 minutes. Routine cases went from 30 minutes to 15-22 minutes.

*The relationship with Anthropic.* Andrew Crowder, Vice President of Engineering at Carta Healthcare, said the company was excited to grow its usage of Anthropic's models. He added: "We also look forward to expanding our technical relationship as we explore new possibilities with Claude."